Halfway through typing a long request in Claude Code, a technical writer decides that she first wants to undo Claude's last edit. She presses `Esc` twice, her draft vanishes, and no menu appears.

Double `Esc` opens Claude Code's rewind menu, the list of earlier prompts to restore or summarize from, when the prompt input is empty. Outside vim mode, if the input contains text, the same keys clear the text instead.

Her draft isn't lost, because the cleared text is saved to her input history. With the input now empty, she presses `Esc` twice again to open the menu, finishes there, and then presses `Up` to recall the draft. Running `/rewind` opens the same menu. Someone working in vim mode presses `Esc` twice from NORMAL mode.